Working from a borrowed laptop, a consulting engineer opens her valve model in a browser and asks for a sweep of wall thicknesses. It won't run. The design-space-explore skill in Anthropic's Claude for Manufacturing plugin relies on a connector to Autodesk Fusion that acts on the document open in the desktop app. If Fusion isn't open, or the customer uses Fusion's web client, the connector cannot work at all, because there is no server-side fetch path to pull the model from. The skill tells Claude to detect this and say so plainly: it cannot generate variants, and what is needed is Fusion desktop with the document open. To proceed, she has to open the valve model in the desktop application.